**I count about ten features in our Claude app that deserve testing. Can they share one eval to save setup time?**

Keep it to one flow per eval. An eval consists of input examples, a way to run the app on each input, and a way to grade each output, and both the inputs and the grading differ from feature to feature. A classifier, a summarizer and an agent loop living in the same app need different cases and different graders, which is why a grand unified benchmark is the wrong thing to build.

Having ten candidates is normal for a single app. Choose among them by asking which use-case or feature you need a number for first, then pin that one down and build its eval.